**Are Managed Agents transcripts discarded when a session ends?**

*I assumed Claude Managed Agents sessions leave nothing behind and fall under zero data retention. Is that how it works?*

That isn't the case. Claude Managed Agents (beta) is not eligible for zero data retention (ZDR). There is one exception: self-hosted Managed Agents under Legacy ZDR. Sessions in Managed Agents are stateful resources, and their transcripts persist until you delete them. A session finishing its work therefore doesn't remove the transcript, and deletion is a step you take yourself. Unless you run self-hosted Managed Agents under Legacy ZDR, treat the product as outside ZDR and delete transcripts that you no longer want kept.